The response that carries a `compaction` block on a Claude message thread is never stored, and neither are the messages of the request that produced it. Continuing from that response's `id` returns a 404 error. Since a thread is append-only, the summary from beta threshold compaction (`compact-2026-01-12`) has to seed a new thread. With async tools, that new thread can't accept the later results of a tool call that is still running. Thread compaction is available on the Claude API, Claude Platform on AWS, and Claude in Microsoft Foundry.